Two contractors are splitting the work on a chat assistant for a furniture workshop's cut lists. The back-end contractor has quoted for a message-history store, a tool runner and a loop that calls the model, and the client asks whether all of that is necessary.

Anthropic's chat-framework quickstarts for Claude Managed Agents (beta) show a different split. The server-side half is a managed session, a running agent instance. It runs the agent loop, holds the transcript, runs tools in a sandbox and streams events. The front-end half is the chat framework, which renders the chat surface and the events that arrive.

All three quoted items therefore match jobs the session already does in that design. The contractors can study the division in the `anthropics/claude-quickstarts` repository, where apps built on Vercel's Chat SDK, assistant-ui and CopilotKit each follow it.